Fallback credit has two separate model lists on Amazon Bedrock. The feature, a Messages API beta, returns a token with a refusal so that a retry on another model costs less. On Amazon Bedrock it covers Claude Fable 5.1, Claude Mythos 5.1, Claude Fable 5, Claude Opus 5.5, Claude Opus 5, and Claude Sonnet 5.5. On Amazon Bedrock (bedrock-runtime) it covers Claude Fable 5.2, Claude Opus 5.6, and Claude Sonnet 5.6.